Reliability on long-horizon tasks took its next big step change with Claude Opus 4.5, opening up a new class of projects, in the judgment of Lovable product lead Alexandre Pesant. The earlier milestone he identified was getting agents to work at all, which he credited to Claude Sonnet 3.5 as the first model to do so. Both assessments appear in Anthropic's case study on Lovable, whose product builds software from plain-language descriptions.